Suppose you quit your terminal app, leave the computer on, and later find on your phone that the Claude Code session is offline. That is expected under Remote Control, where Claude runs locally and your phone is only a window into the session. Leaving the machine powered on is not enough, because the `claude` process must also stay alive. A laptop that went to sleep or had its lid closed is the recoverable case: after it is back online, Claude Code restores the connection automatically.